**Worked example: reading `calculations.csv` in the S&P Global tear-sheet skill**

When the tear-sheet skill of the S&P Global plugin (in Anthropic's anthropics/financial-services repository) has Claude derive metrics for a company profile, the results are written to `/tmp/tear-sheet/calculations.csv`. Each row records the metric's name, its value, the formula and the input components. The skill gives these example rows:

```
metric,value,formula,components
gross_margin_fy2024,72.4%,gross_profit/revenue,"9524/13159"
revenue_growth_fy2024,12.3%,(current-prior)/prior,"13159/11716"
net_debt_fy2024,2150,total_debt-cash,"4200-2050"
```

**Row one: gross margin.** The check is Gross Margin = Gross Profit / Revenue. Dividing 9524 by 13159 gives 72.4%, which matches the stored value. EBITDA Margin is tested the same way, as EBITDA / Revenue. Had a margin disagreed with its raw numbers, the skill would have Claude use the computation from raw components.

**Row two: revenue growth.** Year-over-year growth must equal (Current − Prior) / Prior. With a current value of 13159 and a prior value of 11716, the difference is 1443, and 1443 divided by 11716 is 12.3%. When both underlying values are at hand, as they are here, Claude is told not to rely on a pre-computed growth rate.

**Row three: net debt.** Total debt of 4200 minus cash of 2050 leaves 2150.

**When a check fails.** The skill prescribes two moves in order. Claude first attempts a recalculation from raw data. If the figure remains inconsistent, the metric is flagged as "N/A" and the incorrect number is not published. The skill's stated reason is that "Quiet math errors in a tear sheet destroy credibility."